Harvest planning at a vineyard runs through software that calls Claude Platform on AWS. Photos of vine rows are attached again with each follow-up question, and the developer is also sketching an agent that would crunch the yield spreadsheets. She needs to know whether stored, reusable documents work for both jobs on this platform.

They do. Claude Platform on AWS supports the Files API through two APIs, the Messages API and Managed Agents, and each has the status Available on all models.

A photo is uploaded once and receives a `file_id`. Follow-up questions in the Messages API refer to that ID in an `image` block, and the file content used in each request is priced as input tokens. For the agent, Managed Agents mounts the spreadsheets read-only in the session's sandbox under `/mnt/session/uploads`. It can also take a photo's `file_id` in an `image` block of a `user.message` event.